**Scripting a quarterly key swap for our Compliance API poller. Can the delete step run in parallel with the deploy?**

No. Make the delete step wait for a successful check. Anthropic's Compliance API has no grace period for deleted keys: once you remove a Compliance Access Key or a Console Admin API key, the deletion applies to the very next request. If the delete finishes before your poller holds the new secret, its calls fail.

Sequence the work like this:

1. Create a replacement key with the same scopes.
2. Update the poller to use the replacement.
3. Verify that the poller's calls succeed with it.
4. Delete the old key.

Keeping the deletion at the end is what avoids an outage.